**Repeated spawning of a rostered agent**

Spawning starts a thread for an agent on the lead's roster, and Claude Managed Agents (beta) allows the same rostered agent to be spawned many times in a multiagent session. Each thread has its own conversation history and a fresh context window. A lead that has changed some code can therefore hand one review brief to several read-only reviewer threads and collect independent passes. This is not meant for agents that answer questions one at a time, where extra checkers of the same answer multiply the cost of every answer.